**Q: I inherited a third-party Claude Desktop config with an undocumented client-certificate fallback setting in it. We need that for our TLS client certificates to work, right?**

Releases from 1.49585.0 on no longer read that setting, because the app presents TLS client certificates natively. Claude Desktop v1.52386.0 (2026-09-10) deprecated it for third-party (3P) deployments. At that point, deployments that still set it kept working unchanged, but the release set a schedule: users would see an in-app deprecation warning from November 3, 2026, and the setting would stop being accepted on November 17, 2026. Check your device versions before deleting it. The guidance was to remove the setting once every device is on 1.49585.0 or later.